**Who generated a Claude Code event?**

Signing in to Claude Code with a Claude account adds the person's identity to each OpenTelemetry event as `user.email`, `user.account_uuid`, `user.account_id`, and `organization.id`. For a cloud session, the condition is that the credentials belonging to the session carry those values. Events also have `user.id` and a per-session `session.id`. All of these belong to the set that Claude Code calls the standard attributes.